A Python bot posts a daily fishing forecast to a marina's message board. It takes whatever sits at position zero of Claude's reply and treats that as the forecast. Since the move to Claude Opus 5.6, that step sometimes breaks because the item there isn't text.

A Messages API response holds a list of content blocks, each with a type. Adaptive thinking is always on for Claude Opus 5.6, so `thinking` blocks can come ahead of the `text` block. Position is therefore unreliable, and the bot should pick blocks by type:

```python
response = client.messages.create(
    model="claude-opus-5-6",
    max_tokens=16000,
    messages=[{"role": "user", "content": "..."}],
)

for block in response.content:
    if block.type == "text":
        print(block.text)
```

The loop prints the forecast whether or not a `thinking` block arrives first.